**Making sure a verification step runs, and runs in order**

Telling an agent to double-check its findings leaves verification as an instruction that has to be remembered. Putting that step into a script's control flow removes the dependence on memory: verifier agents run first and skeptic agents challenge their verdicts afterward because the code sequences them so. Claude Code provides this through dynamic workflows, in which the orchestration plan is a JavaScript script executed by a runtime.